`read:org_audit` is a scope that an Admin API key can carry. In the user management beta that launched on July 14, 2026 for all Claude Enterprise (claude.ai) organizations, a key with this scope could call every user-management `GET` endpoint of the Admin API. The beta's header rule was a separate matter: group and custom-role requests required `anthropic-beta: ce-user-management-2026-07-13`, while member and invite requests took no beta header.